**The output of the testing-strategy skill**

The testing-strategy skill in Anthropic's Engineering plugin tells Claude to produce a test plan as its output. The plan has four required parts: what to test, the test type for each area, coverage targets and example test cases. The skill adds a further instruction concerning tests that are already in place, worded as "Identify gaps in existing coverage." These directions appear under the "Output" heading of the skill's SKILL.md file.